The following Python script in an Agent Skill fails on a missing or inaccessible file and leaves Claude to figure out the problem:

```python
def process_file(path):
    return open(path).read()
```

A better `process_file(path)` deals with both cases explicitly. On `FileNotFoundError` it prints a message, creates the file with default content and returns `""`. On `PermissionError` it prints that the path cannot be accessed and returns `""` as a default. Putting error handling inside the bundled script in this way is the principle called "solve, don't defer."